**The in-app updater of Claude Desktop for Windows**

The in-app updater in Claude Desktop for Windows checks for updates approximately every four hours by default and applies them automatically. It does this independently of the version that an MDM (the organization's device management tool) has assigned. To keep the two from conflicting, administrators on Team or Enterprise plans should decide before deploying which one owns updates: either the MDM manages versions, or Claude Desktop manages them.